**Two responders, two reversals**

Consider two Claude Enterprise responders whose caps were raised for the same incident. The first had an individual cap beforehand, so that recorded value is restored. The second had no individual cap, so the override created for the incident is deleted through `DELETE /v1/organizations/spend_limits/{spend_limit_id}`. Either one also leaves the incident-responders group if they joined it temporarily. These reversals make up the rollback in the Spend Limits API's incident workflow, which runs when the incident system marks the incident closed.